**Prefilled responses on pre-4.6 Claude models**

Prefilled responses, meaning partial assistant messages that Claude picks up and extends, remain supported in the Claude API on models released before the Claude 4.6 generation. Support for them on the last assistant turn ends with Claude 4.6 models, later models and Claude Mythos Preview, which answer such requests with a 400 error. Model intelligence and instruction following have improved enough that most jobs once done by prefill no longer need it.